Marisol runs sales for a small logistics software company. Her team already keeps its leads and outreach in Apollo.io, and she wants to find prospects, fill in their details and queue them for outreach from inside Claude. Before she tries anything, she wants to know who built the tool and how it is licensed.

The Apollo plugin for Claude Code and Cowork covers that work: it lets users prospect, enrich leads and load outreach sequences with Apollo.io. It is listed in the `partner-built` folder of the `anthropics/knowledge-work-plugins` GitHub repository, with its README at `partner-built/apollo/README.md`. The plugin is powered by the Apollo MCP Server. The README's credits split authorship in two: the MCP server is by Apollo.io, and the plugin specification is by Anthropic. The plugin's license is MIT.